**Q: I'm new to this. In the workflow that the Binder Gauntlet template describes, what goes in, and how big are the proteins that come out?**

The template use case statement in Anthropic's Binder Gauntlet guide, found in the anthropics/life-sciences repository, lists the inputs as public Protein Data Bank entries and UniProt records and, later, the organisation's own unpublished structures of the same kinds of target. In each session it describes, the model reads experimental structures of a target protein domain and proposes a binding site with a stated rationale. It then runs backbone-generation and sequence-design tools. The candidates those tools produce are miniprotein binders of roughly 50 to 120 residues, a residue being one amino acid in the chain.